**Q: My dotfiles repo is public and full of personal config. Will Claude Code's auto mode refuse to push it? And what if it can't tell whether a repo is public?**

For a repository known to be public, auto mode's classifier model blocks pushing secrets, personal or entrusted data, or confidential material that isn't part of that repository's own work. A dotfiles repository's own subject matter is the one exception, and it applies to personal or entrusted data, so secrets remain blocked. Content from a private repository reaching any public surface is blocked in the same way.

When visibility isn't established, that uncertainty alone doesn't cause a block. The classifier judges the content against its other rules instead.